**Change request: store new vault credential secrets in HashiCorp Vault (Docker Compose)**

**System:** self-hosted Claude Managed Agents server, Docker Compose stack on an amd64 machine.

**Summary:** By default the server keeps the secrets of vault credentials in its database. This change adds a `secret_store` section to the settings file. Afterward, each new vault credential's secret is written to HashiCorp Vault under a prefix reserved for the server, and the database stores a reference to it.

**Settings to add:**

```yaml
secret_store:
  type: hashicorp_vault
  address: https://vault.internal:8200
  prefix: cma-server/prod/
  approle:
    role_id: <role-id>
    secret_id_file: /run/vault/secret-id
```

AppRole is the login method for Docker Compose. The role ID appears in the settings, while the server reads the secret ID from the file at `secret_id_file`.

**Vault access:** Take `iam/hashicorp-vault-policy.hcl` from the release archive, replace its placeholders, and attach the policy to the identity that the server runs as.

**Test:** `validate-store` writes a test secret under the prefix, reads it back, and deletes it, all without starting the server. With Compose it runs in the server's container:

```bash
docker compose exec cma-server /opt/cma-server/bin/linux_amd64/cma-server validate-store -config /etc/cma-server/config.yaml
```

An Arm machine would use `linux_arm64` where this path has `linux_amd64`.

**Follow-up rule:** The check is required before the first start, and it is repeated whenever the Vault policy changes.

**Risk:** If the `secret_store` section is later removed, `type` or `prefix` is changed, or `address` is pointed at another Vault, the server no longer finds secrets written before that change. Restoring the old values brings them back into reach.